A game studio's tools engineer spends every Monday morning skimming rendering blogs and pasting links into a chat thread for the team. Some weeks the roundup slips, and nobody hears about a useful post until a month later. She wants the reading and the write-up to happen without her.

Claude Managed Agents has a quickstart template for this job, called Field monitor. It is an agent that scans software blogs for a topic and writes a weekly what-changed brief. The template comes in two parts. The agent definition is a markdown file that sets the model, the tools and the instructions. The deployment, named "Weekly field digest", is a YAML file that points at the agent and adds a first message, a cron schedule and a spending limit. She can edit the instructions to suit her topic and leave the timing to the deployment.